Halfway through a large data analysis run, a team decides that the job is no longer needed and wants it removed. While Claude is still processing the requests, deletion cannot be the first move. The team cancels the job first, keeping in mind that a cancellation might not take effect immediately, and deletes it afterward. In the Message Batches API, which handles such asynchronous groups of Messages requests, that second step is `DELETE /v1/messages/batches/{batch_id}`.